A pottery studio's class-booking system is written in Ruby, and its developer wants Claude to read the glaze-safety sheets that suppliers send as PDFs. She remembers that storing documents with Anthropic once meant opting in through a special header, so she goes looking for the value to paste in.

None is needed. The Claude Files API, which lets an application upload a file and then refer to it by ID in a message, is out of beta. In the Anthropic Ruby SDK it lives at `client.files` and takes no beta header. The one condition is the SDK version: 1.64.0 or later.

```ruby
require "pathname"

file = client.files.upload(
  file: Anthropic::FilePart.new(Pathname("glaze-safety.pdf"), content_type: "application/pdf")
)
```

If she finds an older project of hers still sending the `files-api-2025-04-14` beta header, that code can be moved off the header.